Frequent failures in a summarization evaluation can point to a flaw in the test itself. For that reason, the Claude Cookbook summarization guide (August 7, 2024) advises studying results from Promptfoo, the open source evaluation toolkit, to find strengths and weaknesses, and correcting any eval that misjudges performance. One of its own checks failed a lot, probably because certain documents lacked the details that the XML tags called for. That check was the `contains` eval.